**How to measure quality across five languages?**

*Claude app, five locales, launching soon. How do we get from "looks fine to me" to actual measurements?*

Define success criteria first, then build evaluations, meaning tests that measure output against those criteria. The general evaluation methods for Claude applications are the ones to use, applied to each language that your app supports, so you end up with five sets of results.

Per-language measurement matters because performance varies by language. On Global-MMLU, a 42-language extension of the MMLU test set, Claude Sonnet 5.6 reaches 99.2% of its English score in Spanish and 95.0% in Yoruba (zero-shot, adaptive thinking at `max` effort). Claude is also capable in many languages beyond the benchmarked ones, so include those locales in your tests too.